The head brewer's tasting-note format must stay untouched, and the developer of a craft brewery's label-copy assistant fears that an automated tuning process will rewrite it anyway. The assistant runs on the Claude API and has an eval, a fixed set of scored test cases.

Hill-climbing through `/claude-api hillclimb` leaves that choice with the developer. The workflow is opinionated only about measurement: reading actual transcripts, knowing which change caused which effect, recording what was tried, not tuning on scored cases, and treating the test-set delta versus the starting point as the result. What is in scope to change, which change to try next and whether to spend another round all belong to the user. The agent running the workflow asks rather than assumes and offers a recommended default, so the developer can declare the tasting-note format out of scope.